# Troubleshooting the first lesson of AI Capabilities and Limitations

These entries cover snags in the introductory lesson of Claude Academy's AI Capabilities and Limitations course and its exercise, "Mapping Your Current AI Use".

**"I've barely used AI, so I have nothing to list."**
The exercise normally calls for 4–6 tasks you really did with AI in the past two weeks. A learner with little AI use so far lists tasks they would like to use it for.

**"The risks the assistant named don't sound like my work."**
After you share your list with Claude or any other AI assistant, you ask, "For each of these tasks, what's one way this could go wrong if I'm not paying attention?" The ways of going wrong that it names, called failure modes, may not feel relatable. In that case, push back with "That doesn't match my experience. Here's what actually went wrong..." and describe what happened.

**"I can't explain why one task felt risky and another didn't."**
The lesson's reflection asks you to sort your listed tasks into those that felt "safe" to hand to AI and those that felt risky, and then asks whether you can articulate why yet. Its other question asks outright for something you couldn't explain when it happened: one AI behavior you noticed, whether good or bad.

**"I finished the exercise. Can I throw the list away?"**
Hold onto it. Every later exercise in the course rests on this list, and each lesson brings you back to it.